**Is a partial driver at risk of crashing the loop?**

No: a request for an action the driver lacks is answered with an error, and the run continues. Take a driver that has no `find` method. If Claude calls `find` anyway, the SDK returns the error itself. This is how the beta browser toolset in the Python and TypeScript SDKs treats members, meaning browser actions, that a `BetaAbstractBrowserToolset20260801` subclass doesn't implement.